Suppose a report should cover usage of either Claude Opus 5.6 (`claude-opus-5-6`) or Claude Sonnet 5 (`claude-sonnet-5`), but only from one API key. The beta Usage and Cost Analytics API expresses this directly: alternatives go in one filter, whose values are ORed, and additional conditions go in other filters, which are ANDed. In a URL, each value gets its own bracketed entry, up to 100 per filter, here using `models[]` and `api_key_ids[]`:

```text
models[]=claude-opus-5-6&models[]=claude-sonnet-5&api_key_ids[]=apikey_01Rj2N8SVvo6BePZj99NhmiT
```